**Checklist before approving a plan from the Anthropic Terraform provider**

Whoever prepares a change with the beta `anthropics/anthropic` provider should show the plan to the user who owns the resources. An apply, a destroy or the removal of protection waits for that person's agreement. Four checks belong in the review.

1. **Is anything destroyed or replaced?** The `deletion_protection` setting defaults to on, and a protected resource can be neither destroyed nor replaced until an earlier, separate apply has switched the protection off. Some resource types lack the setting altogether, so confirm on the Terraform Registry whether the affected type has it.

2. **Is a skill or a workspace among the destroyed resources?** Removing an `anthropic_skill` deletes all of its versions. Removing an `anthropic_workspace` archives the workspace permanently, and the API keys belonging to it stop working.

3. **Where will the state be written?** Terraform state, the record of what the configuration manages, holds agents' system prompts, memory content and inline skill files as plain text. The backend that stores it needs encryption and access control.

4. **How do secrets enter the configuration?** They belong in write-only arguments, recognizable by the suffix `_wo`, which require Terraform 1.11 or later. The value should come from an ephemeral variable:

```hcl
variable "secret_value" {
  type      = string
  ephemeral = true
}
```

Each `_wo` argument has a matching `_wo_version` argument that should be set. When the purpose of the change is to send a new secret, check that the `_wo_version` value has been changed, since that change is what sends the new value.